**Account info environment variables for Claude Code SDK callers**

`CLAUDE_CODE_ACCOUNT_UUID`, `CLAUDE_CODE_USER_EMAIL` and `CLAUDE_CODE_ORGANIZATION_UUID` are three environment variables that Claude Code 2.1.51 added on February 24, 2026. They were meant for SDK callers, letting them provide account info synchronously. The change eliminated a race condition in which early telemetry events lacked account metadata.

```
CLAUDE_CODE_ACCOUNT_UUID
CLAUDE_CODE_USER_EMAIL
CLAUDE_CODE_ORGANIZATION_UUID
```